**Why the Claude Meetings assistant was stopped**

Either a member or the service can stop the Claude Meetings assistant. A member's stop from the app leaves no cause in the record. A service stop gives one: a person in the call asking the assistant to go yields `asked_to_leave`, an outsider in the meeting or an unreadable participant list yields `participants_not_verified`, other service reasons yield `service_ended`, and reasons without a published value yet appear as `unspecified`. Anthropic's Compliance API puts these in the `cause` field of the `meeting_assistant_stopped` activity from `GET /v1/compliance/activities`.